**Host support for MCP elicitation, as listed by `build-mcp-server`**

The elicitation reference in Anthropic's `build-mcp-server` skill describes host support for elicitation as very recent. Elicitation is the Model Context Protocol feature that lets a server ask the user for structured input through a native form during a tool call. The reference gives a status for three hosts. Claude Code has supported it since v2.1.76, in both `form` and `url` modes. Claude Desktop is unconfirmed, and the reference judges support there as likely not yet present or very recent. The status of claude.ai is unknown.